**In anthropic-sdk-python, the file is already private, like `_files.py`. I assume the internal functions inside it should be underscored too, to be safe?**

No. The repository's CLAUDE.md contributor guide says that in a file whose own name starts with `_`, no function, class or constant gets an underscore prefix. The file name already marks the contents as private, so a second underscore adds nothing. It also has a cost: it makes the pyright type checker's `reportUnusedFunction` check fire on helpers that are used from other modules. In the Anthropic Python SDK, underscore prefixes are meant for public modules only.

TypeVars are treated differently. They always keep the `_T` spelling, whichever kind of file defines them.